`AnthropicGoogleCloud` is a beta client in the Anthropic Python SDK, used for Claude Models on Google Cloud (Anthropic managed). It takes a workspace ID through the `workspace_id` constructor argument, and setting the `ANTHROPIC_GOOGLE_CLOUD_WORKSPACE_ID` environment variable is the alternative. In this example, `...` stands for your workspace ID.

```python
from anthropic import AnthropicGoogleCloud

client = AnthropicGoogleCloud(workspace_id=...)
```